**Before I add `cost_type` to our nightly spend export, will anything else in the response change?**

Two things will, and `token_type` triggers the same pair. On `GET /v1/organizations/analytics/cost` in the Usage and Cost Analytics API (beta), grouping by either dimension sets `cost.requests` to `null` on every row. If your export has a request-count column, make it nullable or fill it from a query without those dimensions.

The second change is page size. `limit` doesn't apply to `cost_type` or `token_type`, so a page can hold more rows than the `limit` you sent. Remove any fixed-size buffer or check that treats `limit` as a hard ceiling on row count.